After several rounds of reviewing the same mistake in hand-written Ruby files, a maintainer of the Anthropic SDK for Ruby wants to write it down so that future reviewers catch it. He opens `REVIEW.md` in anthropics/anthropic-sdk-ruby and wonders where his new line can go.

Only one part of the file is meant for him. Under the heading "This repository's own rules", `REVIEW.md` states: "The generator writes the rest of this file." Rules for reviewing the repository's hand-written code belong in that section, which has its own lists of things to report as Important and things not to report. A change anywhere else in the file belongs in the generator, so he adds his rule under "This repository's own rules". If he wanted to reword one of the general items higher up, he would make that change in the generator instead.